An employee at an engineering firm calls the night-shift administrator. She needs to sign out of the security client on her laptop and asks him for a single-use password to do it. All he has to go on is her work email address.

The client is Zscaler Client Connector (ZCC), and the Zscaler plugin for Claude has a skill named `zcc-generate-logout-otp` that generates a One-Time Logout Password (OTP) for a ZCC user. It walks the admin through a sequence. The starting point is a user identifier, which can be either an email or a device name, so the address he holds is enough to begin. From there the skill moves through device lookup, then confirmation, then OTP retrieval. Had she known only her laptop's name, that would have served as the identifier too.